**I manage a few properties and a colleague mentioned the Yardi Virtuoso plugin for Claude. I figured it was only for investment people who can write database queries. Am I wrong?**

That assumption is mistaken on both counts. The Claude marketplace listing for Yardi Virtuoso names three groups of users: investment professionals, property management professionals and asset management professionals. Property managers are therefore part of the intended audience. As for queries, the plugin is described as working through natural language, meaning that users ask in ordinary sentences. The listing names four kinds of material that these professionals can query this way: financial models, predictive maintenance insights, market analysis and portfolio data.